**`create` and `retrieve` versus `results`: what each returns (Rust)**

`batches.create` and `batches.retrieve` both return the Message Batch object in the Anthropic Rust SDK, with fields such as `id` and `processing_status`. `batches.results` is different: it supplies the per-request outputs from Claude's Message Batches API, which are read one line at a time with `try_next()` until it yields `None`.

```rust
let mut batch = batches.create(requests).await?;   // batch object
batch = batches.retrieve(&batch.id).await?;        // batch object

// once the batch has ended
let mut results = batches.results(&batch.id).await?;
while let Some(line) = results.try_next().await? {
    println!("{}", line.custom_id);
}
```